**Where do my standing instructions for Claude go when I call count_tokens?**

Those instructions are the system prompt, the text that gives Claude context and instructions such as a particular goal or role. In a Claude API request to `POST /v1/messages/count_tokens`, it goes in the optional top-level `system` parameter, next to `messages` and `model`. The parameter takes either a string or an array of TextBlockParam text blocks. Here is the array form:

```json
{
  "model": "claude-opus-5-5",
  "system": [{"type": "text", "text": "Today's date is 2024-06-01."}],
  "messages": [{"role": "user", "content": "Hello, world"}]
}
```

The `input_tokens` total in the response includes the system prompt along with the messages and any tools.